A freelance developer starts a contract with a new client, and Claude Code on her laptop is still logged in with an account from her previous client's organization. After an update, her session refuses to start under the new client's settings.

Those settings use `forceLoginOrgUUID` together with `forceRemoteSettingsRefresh`. Claude Code 2.1.354 changed `forceLoginOrgUUID` so that, with `forceRemoteSettingsRefresh`, some sessions with a login from another organization no longer start. Her leftover login is one from another organization, which matches that condition.

The fix is to log out and then log in again, in this order:

```bash
claude auth logout
claude auth login
```

The change affects some such sessions rather than all of them, so a colleague with a similar login might not hit the problem.